The `google_cloud` extra and the `vertex` extra each add one Google Cloud integration to the Anthropic Python SDK; extras are optional add-ons given in brackets to pip. `google_cloud` covers Claude Models on Google Cloud (Anthropic managed), and `vertex` covers Claude Models on Google Cloud (Google managed).

```bash
pip install "anthropic[google_cloud]"  # Anthropic managed
pip install "anthropic[vertex]"        # Google managed
```